A user of Claude Desktop on 3P (Claude Desktop on a third-party provider) can have their sessions, projects, memory, scheduled tasks, skills, uploaded plugins, and similar app data saved into one zip file. The file isn't encrypted, and it leaves out Claude Code CLI sessions. Both devices involved in a transfer must run 4.23118.0 or later. An admin has to allow this under `claudeAiImport`: `enabled` must be `true`, or the export key does nothing. The feature is called session export, and its key is `exportEnabled`.